**I use a Mac mini as my remote machine in Claude Desktop. A script that talks to another device on the LAN gets "No route to host", yet the same script runs fine when I ssh in by hand. Is my network broken?**

Probably not. When the remote machine runs macOS, the operating system can block a Claude Desktop SSH session from that Mac's local network. Any command in the session that connects to another device on that network then fails with `No route to host`, even though the identical command succeeds over `ssh` in a terminal. A successful terminal test therefore doesn't rule this cause out. The fix, on macOS 15.5 or later, is for an administrator of the Mac to add the network to its allowed local networks and then restart it, which opens that network to every program on the Mac.